**A workflow run stays paused after the budget was raised**

Raising or removing the spend cap on a Claude Managed Agents session restarts only what the cap itself halted. If one workflow run remains paused afterward and no `workflow_run.status_running` event arrives for it, check whether an interrupt paused it, including one sent while the session sat at its budget. In the Managed Agents beta, budget updates leave interrupt-paused runs alone. The order of the fix matters, because new messages are rejected at the cap: update the budget first, and then ask the agent to continue its runs with a `user.message` event.